**The agent in my email-agent demo keeps creating actions over a long session. Is there a way to clear out the stale ones, and what happens if someone runs one afterwards?**

Call `ActionsManager.pruneInstances()`, an optional TypeScript cleanup method in the Actions Specification (v2) of the email-agent demo (anthropics/claude-agent-sdk-demos). It deletes every action instance (an agent-created action with its parameters filled in) whose `createdAt` is more than `maxAge` milliseconds old.

```typescript
pruneInstances(maxAge: number = 3600000)
```

The default of `3600000` is one hour, and you can pass a different number of milliseconds. A pruned instance is removed from the manager's in-memory map, so a later `executeAction` call with its ID returns `{ success: false, message: "Action instance not found" }`.